**My click ripple shows up upside down**

*I pass the click position from `ui.pointer` into my backdrop shader. Click near the top and the effect lands near the bottom. What gives?*

The two coordinate systems start from different corners. In a Claude Code mod's `ui.pointer` event, `e.x` and `e.y` go from `0` to `1` measured from the backdrop's top left. The shader's `pixel.uv` uses the same scale but begins at the bottom left. Flip y, and send `e.x` and `1 - e.y` through the `Shader` element's `values` prop:

```javascript
on('ui.pointer', async ($, e, next) => {
  clickX = e.x
  clickY = 1 - e.y
  $.ui.invalidate('ui.render')
  return next(e)
})
```

Declare both numbers in the shader file with `values`. This applies to the Desktop app's Code tab on Claude Code v2.1.326 or later.